Picture a Claude Managed Agents session (beta `managed-agents-2026-04-01`) left running overnight, when one of its tool calls halts and asks for approval. With nobody there to review it, the code handling the pause should respond `deny`. A handler that sends `allow` for each paused call must never be used. Pauses of this kind can occur when the agent's permission policy is `auto`, which appears in the agent definition as `"permission_policy": {"type": "auto"}`.